A systems administrator has to run a Zoom meeting bot on a rack server with no screen, speakers or microphone attached. For this headless operation of the Zoom Meeting SDK on Linux, the partner-built Zoom plugin in anthropics/knowledge-work-plugins provides a script named `setup-pulseaudio.sh`. It starts the PulseAudio daemon, which supplies audio support, and then creates a virtual speaker and a virtual microphone.

```bash
# Start PulseAudio daemon
pulseaudio --start --exit-idle-time=-1

# Create virtual speaker
pactl load-module module-null-sink sink_name=virtual_speaker sink_properties=device.description="Virtual_Speaker"

# Create virtual microphone
pactl load-module module-null-sink sink_name=virtual_mic sink_properties=device.description="Virtual_Microphone"
```

Both devices come from the same command, `pactl load-module module-null-sink`. They differ in name, `sink_name=virtual_speaker` and `sink_name=virtual_mic`, and in their device descriptions. The script goes on to write `~/.config/zoomus.conf` and finishes by printing "PulseAudio configured for headless operation".